The laptop of a developer at a travel-itinerary app is set to Lisbon time, the server runs in another zone, and her script for fetching security sign-offs from Claude Platform builds its start time from the local clock on each page request. She also drops the sort parameter after page one.

Paging Security posture activities in the Compliance API Activity Feed calls for one unchanging query per run. Compute `created_at.gte` once, at the start of the run, in UTC and URL-encoded. Send identical filters and the same `order` with every page. With `order=asc`, passing a page's `last_id` as `after_id` returns the next page of newer activities:

```text
first page:  GET /v1/compliance/activities?{query}
later pages: GET /v1/compliance/activities?{query}&after_id={last_id}
```

Here `{query}` is the fixed string containing `activity_types[]=org_security_control_attestation_updated`, `created_at.gte`, `order=asc` and `limit=5000`. Only `after_id` changes between pages.